**Got my `env_...` ID back for a self-hosted Claude Managed Agents environment. Can I launch the worker now?**

One step comes first: generating an environment key. Open the environment's page in the Console and generate the key there. You can recognize it by its shape, `sk-ant-oat01-...`. Set it as the environment variable `ANTHROPIC_ENVIRONMENT_KEY` on the machine that will host the worker, the process that polls Anthropic's work queue and executes tools in your container.

So the order is: create the environment with `config: {type: "self_hosted"}`, generate the key in the Console, then run the worker through `EnvironmentWorker.run()` in the SDK or `ant beta:worker poll` in the CLI. Sessions then reference the environment with `environment_id=env_...`.